A support request for a cloud account that fails to verify or link in Anthropic's Verification Portal carries three details: your organization's name, the account's ID, and the exact message that you got. The account in question can be an AWS account, a Google Cloud project, or a Microsoft Azure subscription. You can address the request to your Anthropic account team or to [Anthropic support](https://support.claude.com/en/articles/9015913-how-to-get-support), and the same three details belong in it either way.